The author of a weekly markets newsletter wants a paragraph on where highly rated prediction market traders are putting money. She needs a ranked list of accounts, their current buys, and a sense of which topics large bets are moving into or out of.

Smart Money is the part of the Polywhaler plugin for Claude that supplies this. It has three pieces: wallets ranked by Smart Money Score, what those wallets are buying, and net whale flow by category, where whale refers to large trades. She can ask Claude for the ranking first, then for the purchases of the wallets on it, then for the category flow.

Her paragraph should carry Polywhaler's own caveat. Smart Money scores are algorithmic estimates from public trading activity. According to Polywhaler, they are not findings about any person and they are not financial advice.